With the egress policy of the Claude Enterprise MCP tunnel Helm chart enabled, adding one MCP server to the list changes how the release's namespace is treated. The allowance for every pod in that namespace applies only to an empty list and disappears once a single entry exists. An operator who adds a server from elsewhere must therefore also add the same-namespace servers, so that all routed servers appear in `networkPolicy.egress.mcpServers`.